The Sonos plugin for Claude includes lookup tools alongside the tools that play music, group rooms and adjust volume. Five of the lookup tools on its Claude marketplace listing are:

```
get_registered_music_services
get_sonos_favorites
get_sonos_playlists
get_shuffle_repeat_crossfade
get_night_sound_and_speech_enhancement
```

The first three are named for music services, Sonos favorites and Sonos playlists. The last two are named for shuffle, repeat and crossfade, and for night sound and speech enhancement.